**Planning a spending cap for a session with async tools**

Treat a spending cap in Claude Managed Agents as a point where new tool calls stop, not as an exact ceiling. When async tools are on, work already in flight may go on past it: open scripts, the calls they have open, and any pending call you then allow. List cost can end up above the figure you chose. Decide on the cap up front as well, because a session created without one cannot gain it afterward. The setting is the session's `budget`.